Information that should outlast a single Claude Managed Agents session can be kept as text documents that the agent writes and later reads. A collection of such documents is a memory store. If the agent's tool calls execute in a self-hosted sandbox, meaning a sandbox on infrastructure you run, the documents reach it through your worker, which downloads them into the sandbox and then syncs them back to the memory store.